About 4× the wall-clock time was the price of closing one extraction model's paraphrase gap in the Claude for Healthcare contracts skill's measurements. That model found 84% of paraphrased facts, left 9% of documents needing rescue, and reached a measured 96% once the skill's reader agents did the rescue work. It resolved 87% of amendment chains in family mode, where a family of amendments is read in one call, and swept 500 documents in 565 seconds on the one machine used for testing. The README's table labels this model sonnet.